The catalog actions of the Amazon Redshift Data API are `ListDatabases`, `ListSchemas`, `ListTables` and `DescribeTable`. Per the redshift-api skill in Anthropic's claude-tag-plugins repository, each takes the connection fields (target, authentication and `Database`) plus `MaxResults` and `NextToken`. `ListDatabases` returns `Databases`. `ListSchemas` accepts `SchemaPattern`. `ListTables` accepts `SchemaPattern` and `TablePattern`. `DescribeTable` accepts `Schema` and `Table`, and its column descriptions can span pages when a table has many columns. The responses of the last two have these shapes:

```
{"Tables": [{"name", "schema", "type"}]}
{"TableName", "ColumnList": [ColumnMetadata...]}
```